**Error text and returned text in the computer toolset**

Error text from a tool in `BetaAbstractComputerToolset20260801`, the beta computer use class in the Claude Python and TypeScript SDKs, is delivered to Claude without local paths being hidden. The same holds for text that a tool returns normally. Claude reads both, truncated at 4,096 characters. To control what Claude sees on failure, catch exceptions inside each tool, then raise `ToolError` in Python, or throw it in TypeScript, with a message you wrote.